# Worked Example: Tidying a Reader Library with the Readwise Plugin for Claude

Suppose a user has saved many articles about gardening in Reader and wants them gathered and labelled. The Readwise plugin, listed in the Claude marketplace, supports this kind of job: it lets users run semantic searches (searches by meaning) over Readwise highlights and Reader documents, save new documents, create new highlights, move documents and tag them. The steps below match each part of the job to a tool by its name. The order is only one possible arrangement.

**Finding the articles.** The tool for searching is `reader_search_documents`, and `reader_list_documents` lists documents. To look more closely at one result, there is `reader_get_document_details`.

**Checking tags.** Before a new label is chosen, `reader_list_tags` lists the tags in Reader.

**Labelling.** A tag such as "gardening" goes onto an article with `reader_add_tags_to_document`. If an article carries a tag that no longer fits, `reader_remove_tags_from_document` takes it off. Highlights have a parallel pair, `reader_add_tags_to_highlight` and `reader_remove_tags_from_highlight`, which brings the Reader tag tools to five.

**Moving and correcting.** The user can relocate the articles with `reader_move_documents` and change their metadata in bulk with `reader_bulk_edit_document_metadata`.

**Adding one more.** When the user comes across a new gardening article worth keeping, `reader_create_document` is the tool for creating a Reader document.

Across these steps the example touches all six of the plugin's Reader document tools and all five of its Reader tag tools.